A gardener types, "My Meyer lemon has yellow leaves with green veins," into a plant-care app, and the developer wonders where those words go if the agent looks up the symptom. The agent runs on a self-hosted Claude Managed Agents server, so he had assumed that everything in a session stays on his machines.

That assumption stops holding once the `web_search` and `web_fetch` tools are on. An agent's search queries and the URLs that it fetches can carry text from the session to two places: the search service that the inference provider uses, and the sites that the agent reads. The gardener's description could end up in a query.

Domain lists don't change the first path, because each query still goes to the search service. An operator who must keep queries and URLs under their own control gives agents web access through their own MCP server instead.